**What `managed-agents-2026-04-01` is needed for**

A developer who wants to cap an agent session's spend on Claude Platform on AWS, on Claude Models on Google Cloud (Anthropic managed) or on the Claude API must use the beta header `managed-agents-2026-04-01`. The status is beta on all three platforms, and it is beta whichever Managed Agents model the session runs. The capability in question is the Claude Managed Agents session budget.